Friday evening, an engineer at a theater box-office company switches off a batch of cloud keys to see whether anything still depends on them. One of them is the key connected to the company's show-recommendation assistant on Claude Platform. Nothing looks different after five minutes, so she is ready to mark the key as unused.

Five minutes is too short a test. The key serves customer-managed encryption keys (CMEK), the feature in which Anthropic encrypts certain data at rest with a key the customer controls. Within about an hour of the key being disabled, Anthropic can no longer decrypt the data that key protects. A quiet first few minutes therefore says little about whether the key is in use.

Following up with a deletion would be worse: when a CMEK key is deleted, Anthropic can't recover the data it protected.